Driving the Streamlit UI of Anthropic's computer use demo from the command line starts with Playwright and Chromium, which `pip install playwright && python -m playwright install chromium` sets up in any virtual environment. A run then needs a port, a model, a tool version, a prompt and an output directory, with a dash standing in for the default model or tool version. A sixth value sets the wait in seconds and falls back to 180:

```python
port, model, tool_version, prompt, outdir = sys.argv[1:6]
wait_secs = int(sys.argv[6]) if len(sys.argv) > 6 else 180
```

These lines belong to `drive.py` in the claude-quickstarts `verify` skill.